An engineer on a library's IT team has three Python functions and receives from Claude, on Amazon Bedrock, a tool name along with its input. She needs one place that turns the name into the right function call and that fails visibly when the name matches nothing.

The Claude Academy course "Claude with Amazon Bedrock" uses a routing function, `run_tool`, for this job:

```python
def run_tool(tool_name, tool_input):
    if tool_name == "get_current_datetime":
        return get_current_datetime(**tool_input)
    elif tool_name == "set_reminder":
        return set_reminder(**tool_input)
    elif tool_name == "add_duration_to_datetime":
        return add_duration_to_datetime(**tool_input)
    else:
        raise Exception(f"Unknown tool name: {tool_name}")
```

Each `if` or `elif` branch matches one tool name, and `**tool_input` unpacks the input as keyword arguments. An unrecognized name raises an exception containing that name. Adding a tool later means one more branch, plus its JSON schema in the tools array.